**Q: First time contributing here! I copied the README template for a new agent in Anthropic's agent-sdk-workshop repository, and I'm stuck on the part called "The scenario". Am I supposed to explain my code there, or something else?**

Something else: that part is about the situation. In the anthropics/agent-sdk-workshop template, "The scenario" describes what is in the mock data (the simulated data the agent works with) and what situation the agent is handling. It asks you to answer two questions:

- What does a human doing this job have open on their screen?
- What decision are they trying to make?

Picture the person whose job the agent is doing, write down what they would be looking at, and state the decision in front of them.